**`tool_decision` event in Cowork's OpenTelemetry export**

`tool_decision` is logged when a tool permission decision is made in Cowork. Its `decision` attribute is either `"accept"` or `"reject"`. Its `source` attribute gives the decision source as one of six values: `"config"`, `"hook"`, `"user_permanent"`, `"user_temporary"`, `"user_abort"`, or `"user_reject"`. The event is part of Cowork monitoring, which Team and Enterprise plans include and which needs Claude desktop app version 1.1.4173 or later for sessions on a user's computer.